Guests at a cruise line ask a TypeScript concierge bot about shore excursions. Every outbound call has to pass the ship operator's access gateway, which wants a token, and then reach the Claude API, which wants a key. Version 0 of `@anthropic-ai/sdk` sent both when given `apiKey` and `authToken`. Version 1, which uses API version `2026-10-21`, throws a `TypeError` for that pair.

The working arrangement keeps `authToken` for the gateway and supplies the key through `defaultHeaders`:

```typescript
const client = new Anthropic({
  authToken,
  defaultHeaders: { "X-Api-Key": apiKey }
});
```

One step falls to whoever runs the gateway: it has to strip its `Authorization` header before passing the request on. The Claude API expects one credential per request, and here that credential should be the key in `X-Api-Key`.